**Our Claude Enterprise org has CMEK turned on. If I can't migrate my personal account myself, can our admin do it for me and carry my chats over?**

No, because the block applies no matter who starts the move. An Enterprise organization with customer-managed encryption keys (CMEK) turned on can't receive data from a personal Claude account, and neither can one with HIPAA readiness turned on. Either setting alone is enough to stop your data from coming across, whether you begin the move or your admin does. If you want a copy of your data, you can export it first. That export leaves out the original files you uploaded.